"If the CA was revoked" is the variant of certificate authority (CA) replacement for a Claude Enterprise MCP tunnel whose CA is already revoked. You run the procedure that matches what you supplied at deployment, with three changes:

* Deploy the new connect token first if a connect token leaked.
* Leave out revoking the old CA.
* If the procedure uses a setup token, an Owner still revokes it, and on Helm you still delete the `tunnel-setup` Secret.